Getting a new user from Claude's dialog box to a working connector takes a fixed sequence on your authorization server. First it stores what Claude sent and decides what the person sees first. Next it sends its own sign-in request, signs the person in, and presents any sign-up steps. A protected permission screen comes after that and is never skipped, and completing the request comes last. This sequence is how you handle Claude's request each time one arrives in sign-up with Claude from a connector, a beta feature.